`allowed_domains`, `blocked_domains` and `user_location.country` are web search tool fields that can make the Claude API reject a request with a 400 error. The two domain lists are mutually exclusive, so a tool definition that sets both is refused. The `country` field holds a two-letter ISO 3166-1 alpha-2 code, and an unsupported code is refused as well. This definition avoids both errors by using one domain list and the code `US`:

```json
{
  "type": "web_search_20250305",
  "name": "web_search",
  "allowed_domains": ["example.com"],
  "user_location": {"type": "approximate", "country": "US"}
}
```